Skill scanning is a feature of Claude Desktop on third-party (3P) that checks the skills users create or upload in the app. Each scan looks for signs that the content is malicious, such as hidden code execution, credential exposure, or data exfiltration. Starting with Claude Desktop 20.10192.0, the check also covers the plugins that users upload. The feature is off by default and stays off until an administrator turns it on.